**Newbie here, building a web app on Claude Managed Agents. When the agent starts one of those big multi-agent jobs, can my app keep up with what's happening to it?**

Yes. That job is a workflow run: with dynamic workflows (in beta), an agent writes a script that starts many agents and combines their results, and a self-hosted Claude Managed Agents server runs the script in the background. A run has states and events, and your client application tracks the run by following them.

Tracking is worth building in. By default a run can last about a day and can start 1,000 agents. An agent whose multiagent type is `multiagent_20261001` can also start a run without being asked, unless its definition turns workflows off.